**Q: If a compaction summary gets truncated, the Claude API will return an error I can catch, right? My app uses Claude Opus 5.6 and compacts once the conversation reaches a token threshold.**

It won't, so a try/catch doesn't protect you here. With threshold-based compaction (compaction is in beta), a `max_tokens` value that is too low can leave the summary of the conversation cut off or absent, and no error comes back.

The fix is to prevent the problem. Set `max_tokens` to at least 16,000 on every request that turns compaction on, not only on some of them. When Claude Opus 5.6 runs at `xhigh` or `max` effort, raise that to at least 64,000 and stream the response.